Once a tenant asks about a broken heater, a property-management chatbot running Claude Opus 5.6 unlocks a tool for booking a repair visit. The developer appends that tool to the request's `tools` list, and the next response shows the whole conversation being written to cache again.

The cause is render order. The Claude API renders `tools`, then `system`, then `messages`, and the prompt cache is a prefix match, so adding, removing or reordering tool definitions invalidates the tools, system and messages caches together.

The fix is to leave the top-level definitions untouched and express the change as a `tool_addition` block, or a `tool_removal` block when the booking tool should go away. These blocks travel in a system message inside `messages[]`, after the cached prefix. They are in beta: the request needs the header `mid-conversation-tool-changes-2026-07-01` or `inline-tools-2026-09-15`, and a supporting model such as Claude Opus 5.6.